**Enable Remote Control for all sessions**

**Enable Remote Control for all sessions** is an entry in the Claude Code VS Code extension's `/` command menu that connects sessions to Remote Control automatically. The change isn't limited to new sessions: it also applies to those already open in VS Code, and turning it off disconnects them. The entry requires extension v2.1.203 or later, or v2.1.261 for sessions in your other VS Code windows.